Field technicians photograph wiring cabinets, and an industrial-controls app is meant to read the photos alongside years of maintenance notes. The product manager also wants a redrawn wiring picture sent back.

Claude Mythos 5.1, available to organizations verified through Anthropic's verification programs, covers the first half directly. It takes both text and images as input, so photos and notes can both be sent. Its context window is 1M tokens, which leaves room for a long maintenance history.

The second half needs a different design, because Claude Mythos 5.1 produces text only. The app can ask for a written description of the wiring rather than a picture. That reply can run to at most 128K tokens, the maximum output on the synchronous Messages API.